**Q: I @mention my bot and the claude-quickstarts Slack Managed Agents bridge prints nothing at all. No error, no log line. Where do I even start?**

An empty bridge log means Slack isn't reaching your server. Confirm it by looking at ngrok's request log, which lists the requests that came through the tunnel:

```bash
curl localhost:4040/api/requests/http
```

Look for POSTs to `/slack/events`, the path where Slack delivers mentions to the bridge. If there are none, there are two causes to check in the Slack app: either the Event Subscriptions settings were not saved, or Socket Mode is on.